A spreadsheet export at a market research agency shows garbage in one column. Aiko, who maintains it, wrote code that treats every token field in the per-employee Claude report as a plain number, and the column for tokens written to the cache is the one that breaks.

Her export reads the Claude API's Get Per-User Token Usage endpoint, `GET /v1/organizations/analytics/user_usage_report`, a legacy Claude Enterprise report that requires a `read:analytics` key. In its rows, `cache_creation` holds the input tokens for cache creation as an object. An example response splits it into two counts:

```json
"cache_creation": {
  "ephemeral_1h_input_tokens": 0,
  "ephemeral_5m_input_tokens": 0
}
```

Aiko should read `ephemeral_1h_input_tokens` and `ephemeral_5m_input_tokens` from inside the object and give each its own column. By contrast, `cache_read_input_tokens` is a plain number on the row. New integrations should use `GET /v1/organizations/analytics/usage`.